`computer_toolset_20260801` is the type of the computer toolset, the current request shape for computer use (desktop control through screenshots, mouse and keyboard) on the Claude API. It is generally available, so no beta header is sent. Declaring it takes a single entry in the request's `tools` array:

```json
{"type": "computer_toolset_20260801"}
```

The entry carries no `name` field and no display dimensions.